An administrator for a ski-resort snow-report service opens the workspace settings, looking for one switch that keeps all Claude inference in the United States. The service runs on Claude Models on Google Cloud (Anthropic managed), and the geo settings there will not accept an edit.

They are read-only on this platform. The control is the data residency parameter `inference_geo`, and it is set request by request:

```json
{
  "inference_geo": "us"
}
```

Any request that leaves the field out runs with the default, `"global"`, so one forgotten code path, such as a nightly summary job, is not US-only. Adding the field in the single function that builds every request avoids that gap. US-only inference is billed at 1.1x the price, which belongs in the service's cost estimate.